**I've spent years chasing down where market numbers in slide decks came from. My understanding is that figures pulled through IDC Quanta stay traceable to the IDC report they came from. Do I have that right?**

Yes, according to the IDC Quanta listing in the Claude marketplace. It says that every figure is linked to the original IDC document, "so the analyst behind the number is never lost." IDC Quanta is the connector that gives Claude access to IDC's research library, and the linking is described for what it returns: sourced answers, vendor scorecards and competitive briefs on market sizing, vendor evaluation, competitive positioning or forecasts. A market-size number in such a brief would therefore point back to the IDC document it was taken from.